Whether a cobrowse session is connected, disconnected or at its end is tracked by session events. Those three states (connected, disconnected and end) are the ones named for the Zoom Cobrowse SDK by the cobrowse-sdk skill of the Zoom plugin, a Claude plugin for planning, building and debugging Zoom integrations. In that skill's account of the typical session lifecycle, state tracking through session events closes the five-step sequence that opens with SDK initialization.